**Models API and the `server-side-fallback` beta**

The Models API (`beta/models`) returns a Claude model's permitted fallback models, the ones allowed to take over a refused request. Send a `server-side-fallback` beta on the call and read `beta_model_info.allowed_fallback_models`. A `fallback-credit` beta by itself leaves that field out. The lookup is available on three platforms: the Claude API, Claude Platform on AWS, and Claude Models on Google Cloud (Anthropic managed).